A tester for a marathon-registration platform is writing fixtures. The assistant lets Claude Opus 5.6 script queries over runner sign-ups, and she needs to know which kinds of reply can follow once the backend has sent a query result to the waiting script.

Programmatic tool calling on the Claude API, which requires the code execution tool at `code_execution_20260120` or later, gives such a continuation response two possible outcomes. In both, the code first picks up where it paused and processes the result.

One outcome is another pause. The response carries further programmatic `tool_use` blocks and `stop_reason: "tool_use"`, each `caller` names a code execution version, and the backend must answer them all in one user message. The other outcome is completion: the code execution finishes and Claude continues the turn. Her fixtures should include both, and check that the backend uses `stop_reason` and `caller` to tell them apart.